`AnthropicVertex` and its counterparts in the other Anthropic SDK languages spare developers the two request adjustments that Claude Models on Google Cloud (Google managed) otherwise calls for. The SDK relocates the `model` value from the call into the endpoint URL. It also fills in `anthropic_version`, choosing the same API version it uses when talking to the Claude API.